# Practice problems: configuring Claude Fable 5.2

**Problem 1.** A Claude in Microsoft Foundry deployment should use fast mode with Claude Fable 5.2. What two things must be true?

*Answer.* The deployment must be hosted on Anthropic, and requests must use the separate model ID `claude-fable-5-2-fast`.

**Problem 2.** Name the platforms where Messages API requests to Claude Fable 5.2 can use fast mode.

*Answer.* There are four: the Claude API, Claude in Microsoft Foundry, Claude Models on Google Cloud (Anthropic managed), and Claude Models on Google Cloud (Google managed). Fast mode also exists for Claude Mythos 5.2 in Messages API requests.

**Problem 3.** A team uses the advisor tool (beta), in which an executor model gets advice from an advisor model. They want Claude Fable 5.2 as the advisor but don't want to change their executor. Is that allowed, and what should they check?

*Answer.* It is allowed, because every executor model accepts `claude-fable-5-2` as the advisor's `model`. That advisor returns encrypted advice, so they should check any code that reads the advice text.

**Problem 4.** An app on the Claude API runs Claude Fable 5.1 with `computer_20251124` and the `computer-use-2025-11-24` beta header. Does changing only the model to Claude Fable 5.2 work?

*Answer.* It doesn't. Claude Fable 5.1 takes that tool or the `computer_toolset_20260801` toolset, but outside Amazon Bedrock, Claude Fable 5.2 and Claude Mythos 5.2 reject the earlier tool. The app has to migrate to the toolset.

**Problem 5.** A developer proposes `xhigh` effort for all Claude Fable 5.2 traffic and `max` for nightly jobs. Evaluate the plan.

*Answer.* Both settings are too broad. `xhigh` fits the hardest long-running coding and agentic work, where a gain has been measured. `max` is reserved for finding the model's ceiling and for rare tasks where time and tokens don't matter.